# What saving an EFS workspace does in the Claude Console

Under Enterprise Frontier Safeguards (EFS), a beta feature, a tested bucket in your cloud account receives a workspace's Sealed Safety Data once you select it for that workspace. In the Claude Console, that happens on the workspace's **Data retention** page: you pick the **Enterprise Frontier Safeguards** card, choose the bucket under **Sealed Safety Data storage**, and save. The step is repeated for every workspace that should use the bucket. Because the change is delayed, it belongs ahead of any traffic you need stored there.

The same page has a second field, **Safety Case and Transcript storage**. Customers on Claude Platform on AWS select their bucket in it too. On Claude Platform the field may stay empty, but then Safety Cases reach your team only if your organization has access to the Safety Cases API.

Saving also switches off Anthropic Human Review, and that can take up to 2 hours. The place to verify the save is the **Workspaces** page: in the workspace's side panel, **Case review by** should read **My organization**. If it shows something else, reopen the workspace on the **Data retention** page and click **Save** once more, even with nothing edited. When you can't save again, or the field still doesn't read **My organization**, contact your Anthropic account team and hold back real traffic until you have.

One related setting is a recommendation. For a workspace on customer-owned storage, Anthropic strongly advises a customer-managed key beyond the KMS key that the bucket already has, though a workspace can go without one.